**Is there a platform to stay on with an old Haiku model?**

A team that wants to postpone a migration might hope to keep its old Haiku model by switching from the Claude API to Amazon Bedrock, or to Claude Models on Google Cloud (Google managed). That doesn't help, because the retirement is in effect on all three. The retired models are Claude Haiku 3 and Claude Haiku 3.5. Messages API code that calls them needs a migration, for example to Claude Haiku 5.5.